**MCP tunnel setup tokens**

A setup token lets its holder add or revoke a certificate authority (CA) on a Claude Enterprise MCP tunnel. An Owner creates one in claude.ai under **Setup tokens** by clicking **Create setup token** and entering a name. It expires after 1 day unless the Owner selects 7 days under **Expires in**, and it is shown only once. The Owner skips this step when the engineer uses their own certificates.